**When to report a killed Claude Code install on GitHub**

Your operating system and the complete output of the installer are the two things to put in a GitHub issue about a killed Claude Code install, filed at https://github.com/anthropics/claude-code/issues. Reporting is the right step when the exit code shown after `Installation was killed before it could finish` has no fix of its own. That covers 137 when it occurs on macOS, 134 when it occurs on Linux, and any other code without a known remedy.